List Project Tag Values, a beta endpoint of the Claude API, lists the values on a tag key's list. The tag key is chosen through `{project_tag_key_id}` in the path, which ends in `/values`. Results are ordered by each value's lower-case form. The endpoint uses GET and appears in the Apps section of the organization reference, beside Add Project Tag Value, which sends POST to the same path.

```
GET /v1/organizations/apps/project_tag_keys/{project_tag_key_id}/values
```